**`MessageCreateParams::builder()` in the Claude Rust SDK**

`MessageCreateParams::builder()` assembles a Messages request: `.model()` selects a model such as `Model::ClaudeOpus5_6`, `.max_tokens()` takes a number such as `1024`, `.messages()` takes the conversation, and `.build()` finishes the params. A client from `Client::from_env()?` sends them through `client.messages().create(params).await?`. `MessageCreateParams` lives in `anthropic::types::messages`, together with `JsonOutputFormat`, `MessageParam`, `Model` and `OutputConfig`.

```rust
let client = Client::from_env()?;

let params = MessageCreateParams::builder()
    .model(Model::ClaudeOpus5_6)
    .max_tokens(1024)
    .messages([MessageParam::user(prompt)])
    .output_config(OutputConfig::new().format(format))
    .build();
let response = client.messages().create(params).await?;
```

The `.output_config()` line attaches a `JsonOutputFormat` named `format`, which holds a JSON schema for structured outputs.